An employee might link a work Microsoft 365 account to a Claude account that does not belong to the employer's Claude organization. An admin who wants to prevent that kind of connection through the Microsoft 365 connector for Claude, which reaches Outlook, SharePoint, OneDrive and Teams, turns on the setting called "Restrict verified-domain connectors to your enterprise".